A developer building a brand-naming tool on Claude feeds it invented words such as "Zorvanta." She wonders how a language model can process a word that it has never encountered, and considers spelling each one out letter by letter as a workaround.

The explanation lies in tokenization, the encoding of text into tokens, which can be words, subwords, characters or bytes. Larger tokens make inference and pretraining more data-efficient, so they are used when possible. Smaller tokens are what allow a model to handle uncommon or never-before-seen words, such as her invented names. The tokenization method chosen for a model can affect its performance, its vocabulary size and its ability to deal with out-of-vocabulary words. To see how many tokens her names take, she can use token counting with the Claude model that the tool will call.